How development work happens, what agents can accomplish, and effects on business outcomes and organizational structures are the three areas where Anthropic expects change from agentic coding in 2026. Anthropic labels its predictions about the first area foundation trends, those about the second capability trends, and those about the third impact trends. Eight trends are divided among these three categories in the 2026 Agentic Coding Trends Report, Anthropic's guide on claude.com.